**Too little depth, or too much paid for**

Picture two teams using the Claude API. One sends difficult analysis questions and gets superficial replies. The other sends simple, repetitive requests and is billed for reasoning those requests never needed. Their problems run in opposite directions, yet both are reasons to adjust the same feature: thinking, Claude's working-out before an answer. The first team would raise effort, the setting for how readily and deeply Claude thinks, and the second would lower it.